To explain a high bill, an electric utility's assistant pulls a customer's meter readings one month at a time through the Claude API. The raw readings crowd the conversation, and two engineers disagree: one wants to clean them out afterward, the other wants them never to appear.

Claude Platform supports both ideas, at different moments. With programmatic tool calling, Claude writes one script that makes the calls inside Anthropic's code execution sandbox, and the intermediate results never enter the conversation history. With context editing, `tool_result` blocks do enter the history and are removed later, once they have served their purpose.

The monthly lookups form a chain that can run as a single script, so programmatic tool calling matches them. Context editing suits long conversations in which early results were useful for a while and then stopped being relevant.